`mcp-proxy`, the proxy in a Docker Compose install of a Claude Enterprise MCP tunnel, writes `TLS certificate reloaded` to its log when it picks up a new server certificate. After setup adds a certificate authority (CA) and the `openssl verify` check prints `OK`, rerun this from the deployment directory until the line appears:

```bash
docker compose logs --since 1h mcp-proxy
```

Count the line only when its time is later than the setup run. If it is still missing after 2 minutes, create the proxy and tunnel client containers again.